# Decision guide: optional parameters of `POST /v1/messages/count_tokens`

A token-count request to the Claude API is built on `messages` (an array of MessageParam) and `model`. Everything else in the body is optional: `cache_control`, `output_config`, `speed`, `system`, `thinking`, `tool_choice`, and `tools`. The needs below map to those parameters.

**You want a caching marker without choosing the block yourself.** Set the top-level `cache_control`, whose type is CacheControlEphemeral or null. The API applies a cache_control marker to the last cacheable block in the request automatically.

**You want high output-tokens-per-second inference.** Set `speed` to `"fast"`. The other values are `"standard"` and null. On some models, `"fast"` requires the `fast-mode-2026-02-01` beta header.

**You want Claude to judge its own thinking.** Use `{"type": "adaptive"}` in `thinking`, and Claude decides when to think and how much.

**You want to fix the thinking budget.** Use manual extended thinking, `{"type": "enabled"}`, and supply `budget_tokens`, which must be at least 1,024. With either type, thinking tokens are counted against the `max_tokens` limit. Confirm support first: the model determines which `type` values are accepted and what happens if `thinking` is left out.

**You want to control tool use.** Define the tools in `tools`, then set `tool_choice`. It offers four behaviors: use a specific tool, use any available tool, let the model decide, or use no tools.

**You want to configure the output.** Use `output_config`, which holds options for the model's output, such as its format.

**You want to give Claude a goal or role.** Put that context in `system`.